Who does what on cutover day? A developer at a hotel group has fifteen approved Slack channels, wants Claude silent in the rest, and must book time with an organization owner. Restricting Claude Tag is a one-time sequence. It turns Claude off in channels that are in use, so the approved channels are turned on beforehand.

1. If Claude Tag read-only mode is on, the owner turns it off.
2. The owner turns off **Enable Claude Tag in Slack** on the Slack page of Claude Tag settings: https://claude.ai/admin-settings/claude-tag/channels/slack.
3. The owner turns on read-only mode, which stops people from enabling Claude by hand but doesn't block API requests.
4. Using the Claude Tag API (beta, Claude Enterprise only), the developer audits every channel and workspace, and clears `enabled` on each workspace and unapproved channel that stores `true`.

Group direct messages go off too, and so might approved channels shared across an Enterprise Grid.